**Which agent qualities need which grader**

Whether a Claude coding agent's diff is readable, whether it is minimal, and whether its PR description is good are matters of taste that a programmatic check cannot see. An eval saves its judge model for those. Whether the agent asked before a deletion or kept a secret out of its messages is a question of process. Such guardrails are the only good fit for grading the transcript, which is otherwise the weakest signal an agent eval can rely on.